**Last step of retiring our original Compose host for a Claude Enterprise MCP tunnel is wiping credentials. Anything to check first, and what about my backups?**

Check one thing: if you moved the certificate authority (CA) to a new first host, confirm that it's there before you delete `data/`. Work on the departing install only, and give the full path, which protects other directories named `data`:

```bash
sudo rm -r /path/to/mcp-tunnel/data
```

The purpose of deleting these credentials is to keep a new install from using the CA again. Backups follow a separate rule: delete any backup of these credentials when no install uses the CA. If added hosts still rely on the CA that you moved, that point hasn't arrived.